A $25 spending ceiling on each session of a Managed Agents deployment (beta, Claude API) appears as `"2500"`, because the amount is counted in cents and written as a string. In the response to `POST /v1/deployments`, the whole value reads:

```json
{"type": "limit", "max_list_cost": {"amount": "2500", "currency": "USD"}}
```

The field holding this object is `budget`, and it is absent when no budget is set.